Interactive Claude Code sessions take subagent definitions through `--agents` as an inline JSON object, not as a path to a file. To stay interactive, write the JSON directly on the command line. To keep using the file, add `-p` and run non-interactively. A launch without `-p` whose `--agents` value is interpreted as a path gets this refusal:

```text
Error: --agents takes a JSON object, or a file path only with --print (-p)
```